The compaction request in on-demand compaction (beta `compact-2026-09-04` on the Claude API) is mostly a repeat of something already sent. Its `messages` match those of an earlier request exactly. Its model is the one the conversation runs on, and `system`, `tools` and `thinking` keep the conversation's settings. Two things are specific to it: the field `"compaction": {"type": "summarize"}`, which asks for the summary, and a `max_tokens` value with enough room to hold that summary.